Devon, a researcher at a budgeting app, keeps getting questionnaire answers like "it was fine" or "too complicated." The form ends there, and he never learns what was complicated.

Perspective AI addresses this gap, according to its listing in the Claude marketplace. It runs customer research as AI-moderated conversations. The listing contrasts this with a survey, which "collects whatever the question happened to ask." In Perspective AI, an AI interviewer holds a real conversation with each person and follows up when an answer is vague, so a reply like "too complicated" can be pursued further. The results come back in two forms: the quotes themselves and the structured data behind them. Devon can set such a study up through the Perspective AI connector, which gives Claude the controls to design and launch it.